**Batch processing for structured outputs**

Batch processing works with Claude structured outputs, the capability that makes responses follow a developer's schema. It processes these requests at scale with a 50 percent discount. Streaming is compatible as well and serves a different need: it delivers the structured output in pieces instead of as one complete response.